The trade-study-report skill in Anthropic's Claude for Manufacturing plugin expects scores to arrive on inconsistent scales: one criterion rated 1–5 by an engineer, another in raw units from a simulation, a third scored 1–10 by a different reviewer on a prior study. It tells Claude to normalize them onto one comparable scale before weighting and to show that work, placing the raw value, the scale it came from and the normalized value side by side. Without this, the skill says, the weighted total is unverifiable even when it's correct.